**`BetaFederationRule`**

`BetaFederationRule` is the beta Claude API object, with `type: "federation_rule"`, that represents an authorization rule binding an external OpenID Connect (OIDC) identity to Anthropic. The rule tests its match conditions against the verified JWT and then mints an OAuth access token for its target identity. Each minted token is scoped to exactly one workspace in which the rule is enabled. When the rule is enabled for several workspaces, the caller picks the workspace at token exchange time.